# Troubleshooting: 400 Bad Request From a Stateless MCP Server

**Applies to:** Model Context Protocol (MCP) clients on the HTTP transport, talking to a server that follows SEP-2575 ("Make MCP Stateless", created 2025-06-18). That proposal is Final and describes the design as accepted; the current MCP specification governs where it has since changed.

**Symptom:** A request comes back with HTTP status `400 Bad Request`. Two version-related causes produce this status.

**Cause 1: the header and the payload disagree.** Each HTTP request states its protocol version twice, in the `MCP-Protocol-Version` header and in the `io.modelcontextprotocol/protocolVersion` key of the request's `_meta` field. The values MUST be equal, and a server that finds a difference MUST answer `400 Bad Request` (SEP-2243 is the referenced proposal). To fix it, compare the two values and send the same version string in both.

**Cause 2: the server does not implement the version.** A server MUST return a JSON-RPC error for any version it does not implement, with status 400 on HTTP. The version may be one the server has never heard of, or a known one it chose not to support, such as an experimental or draft version.

This case is recognizable from the response body, an `UnsupportedProtocolVersionError`. Its code is `-32022`, the constant `UNSUPPORTED_PROTOCOL_VERSION`. Its `data` object has two members: `requested`, a string with the version the client asked for, and `supported`, an array of the version strings the server accepts.

The fix is the last step of inline version negotiation. Read `supported`, pick a version the client also implements, update both the header and `_meta`, and retry. When the server supports the version in a request, it processes that request normally.